**My Managed Agents session has no way to click anything. What am I missing?**

*I set up an agent in Claude Managed Agents and want it to operate a desktop app with mouse and keyboard. I can't find the setting that switches this on.*

No such setting exists. Mouse, keyboard and screenshot control comes from Claude's computer use tool, and that tool is not available in Claude Managed Agents. It is reached through the Messages API: you send requests to `/v1/messages` and include the `computer` toolset or tool. For the current toolset, that means one entry in `tools`:

```json
{"type": "computer_toolset_20260801"}
```

Claude responds with `tool_use` blocks, and your application runs each call in an environment you control. The desktop part of your project therefore has to be built on the Messages API.